# Experiment proposal: testing an advisor for our Claude Sonnet 5.5 coding agent

**Idea.** In the advisor strategy, an executor model does the task and can consult a second model through the advisor tool. We propose Claude Sonnet 5.5 as executor and Claude Opus 5.5 as advisor.

**Main risk.** Supplying the tool does not mean that the executor will use it. On September 24, 2026, Anthropic ran this exact pair on 20 SWE-bench Pro problems, one attempt each. At `high`, its default effort level, Claude Sonnet 5.5 consulted on none of them. At `xhigh` it consulted on 3 or 4, always on the attempts with the most turns.

**Configurations.** We will copy Anthropic's four. They cross two effort levels with the presence of the system prompt for coding tasks that the advisor tool's documentation suggests.

1. `high` without the prompt (Anthropic saw 0 of 20 consults).
2. `high` with the prompt (0 of 20).
3. `xhigh` without the prompt (3 of 20).
4. `xhigh` with the prompt (4 of 20).

**Baseline.** A pairing needs a solo score to be judged against. For the previous generation, Anthropic paired a Claude Sonnet 5 executor with a Claude Opus 5 advisor at the default effort on August 7 and 8, 2026 (a run and an exact replication), and once at low effort on August 8. It then ran Claude Sonnet 5 alone twice at its default effort. That 77.4% on Anthropic's subset served as the baseline for both pairings. It describes Claude Sonnet 5, so we will measure our own baseline for Claude Sonnet 5.5.

**What we record.** For every attempt we log whether a consult happened, the number of turns, the outcome and the cost.